A used-book marketplace wants fresh blurbs for its entire back catalog. The developer's script loops over listings and calls Claude Haiku 4.5 one request at a time, and his manager asks whether the one-off job can be made cheaper.

Start with the base prices. Claude Haiku 4.5 costs $1 per million input tokens and $5 per million output tokens. The Batch API takes 50% off both input and output, which brings those rates to $0.50 and $2.50 per million tokens.

Suppose the catalog needs 40 million input tokens and 4 million output tokens. At base prices that is $40 plus $20, or $60. Submitted through the Batch API, the same work costs $20 plus $10, or $30. These figures apply to Claude Haiku 4.5, a legacy model; the full list for other models is at https://platform.claude.com/docs/en/about-claude/pricing.